A customer success manager is about to forward a filtered transactions link to a client and wonders whether anything checks it before it reaches her.

In the TRES Finance plugin for Claude Code, the tres-ledger-link skill has a step for that. Step 4 tells Claude to walk every generated TRES Finance URL through a 10-point validation checklist and to fix any failing rule before handing the link over. Among the checks, the path must be exactly `/ledger`, with no tab suffix and no `?id=...`. Spaces must be URL-encoded, so `Custom date` becomes `Custom%20date`. Only filters the user asked for may be included, since the dashboard fills in defaults for everything else and extra parameters add noise.

The remaining checks cover date pairing, booleans, comma-joined lists, letter case, `amountBetween`, spam and `transactionHash`. The skill's rules say to always validate against this checklist before responding.